**`system/plugin_install` events**

`system/plugin_install` is an event that Claude Code emits in the `stream-json` output of a `claude -p` run while marketplace plugins install before the first turn. It appears when `CLAUDE_CODE_SYNC_PLUGIN_INSTALL` is set. The event's `type` is `"system"` and its `subtype` is `"plugin_install"`. It also carries `uuid`, a unique event identifier, and `session_id`, the session that the event belongs to. A program can use these events to surface install progress in its own UI.